"Build on your own" is Anthropic's name for the self-serve path on Claude Platform, its offering for developers who use the Claude API. It includes access to all Claude models, usage-based tiers, automatically increasing rate limits and pay-as-you-go pricing. Deployment is self-serve through the Claude Console, and prompting guides and developer docs are included.